Lucia builds internal tools for a university department. Her offboarding script clears Claude's data for course channels in Slack each term, and it currently prints "done" without looking at the reply. She wants the log to show which channel each call actually removed.

The reply carries that. A successful call to the Claude API's beta Remove Slack Channel endpoint for Claude Tag (`DELETE /v1/organizations/claude_tag/slack_channels/{id}`) returns a `BetaClaudeTagDeletedSlackChannel` object, which confirms that the channel was removed. A 200 response has this shape, with placeholder values:

```json
{
  "id": "id",
  "slack_channel_id": "slack_channel_id",
  "type": "slack_channel_deleted"
}
```

Lucia checks that `type` is `"slack_channel_deleted"` and logs `slack_channel_id`, the removed channel's identifier, which starts with `slch_`. The `id` field is also present but deprecated.